Tobias is a backend developer at a logistics firm, where he calls Claude from the company's shipment-tracking code. In the evenings he wants to build something of his own, a little tool that suggests names for his homebrew recipes. He assumes that working as a private person puts him under a different agreement than the one covering his day job, and he has been hunting for it.

He can stop searching. Use of the Claude API, Anthropic's programmatic interface to Claude, is subject to the Commercial Terms of Service regardless of whether the user is an individual or is representing a company. The integration Tobias builds on behalf of his employer falls under the Commercial Terms of Service, and so does his personal recipe tool. Anthropic welcomes individuals and hobbyists on the Claude API, so the evening project can go ahead under those terms.